Five steps carry a proposed employee handbook edit from request to review in Anthropic's employment-legal plugin. Claude first gathers the change, then compares it with the current handbook text as a diff. Next it looks for cross-references, then works out what happens to state supplements, and it ends with a promise check on whether an earlier promise is being reduced. This sequence is the workflow of the `handbook-updates` skill in anthropics/claude-for-legal.